A genealogy site lets members submit whole boxes of scanned family letters for transcription and summary. Its developer counted tokens, found plenty of room, and assumed that any batch of scans would fit in one request.

Two separate ceilings apply on Claude Models on Google Cloud (Google managed), the offering Google operates in Agent Platform. The first is the context window, measured in tokens: 1M for Claude 4.6 and later models and for Claude Mythos Preview, and 200k for other Claude models. The second is size in bytes, because Agent Platform caps each request payload at 30 MB. With large documents or many images, the 30 MB cap might arrive before the token limit does. The site should measure the payload of each request as well as its tokens, and keep every request within 30 MB even on a 1M-token model such as Claude Sonnet 4.6.